**Search for key fragments, then send**

One step stands between a preserved-thinking replay report and a colleague's inbox: look through it for any fragment of the API key or token you used. After that it can go out, as no conversation messages appear in it. The contents are limited to file names, token counts, digests, headers, entries, statuses and request ids from replaying captures on the first-party Claude API, for example against Claude Mythos 5.1. The report comes from passing `--json` to `drop_block_probe.py`.